Getting a Claude-powered agent into production on Azure involves deploying the model, linking it to actual business workflows, and putting in place the governance and observability controls that a production system needs. A step through each of these, with the deployment done in Microsoft Foundry, is what the on-demand claude.com session "Claude in Microsoft Foundry: Building agents for production" provides.